In its log-email example, the crm-autopilot skill of Anthropic's small-business plugin starts from the user's request "Add this thread to the deal." The skill identifies this as the email path because the user said "this thread". It then gathers context by reading the thread for three things: the subject, the latest message and the email address of the primary external contact. With the made-up sample data, the subject is "Acme Q2 pricing follow-up" and the contact address is `sarah.lin@acme.com`.